**Q: I'm starting a new MCP client and planned on Dynamic Client Registration, since I remember it being the way to get a client ID. Still the right choice?**

For a new implementation, use Client ID Metadata Documents instead. Dynamic Client Registration was deprecated in the Model Context Protocol (MCP) as of protocol version `2026-07-28`, through PR #2858.

With Client ID Metadata Documents, your client hosts a JSON metadata document at an HTTPS URL, and that URL is the client ID. An authorization server signals support with `client_id_metadata_document_supported` in its OAuth Authorization Server metadata.

Dynamic Client Registration has not been removed. It remains available for backwards compatibility with authorization servers that do not support Client ID Metadata Documents, so your client may keep it as a fallback for those servers.